**Q: Where do I set allowed and blocked websites for the built-in browser in the Enterprise Admin Console? And do I need a separate list for Claude in Chrome?**

For Claude Desktop on third-party (3P), go to **Organization settings** on claude.ai and open **Capabilities** in the **Desktop 3P** section. Under **Browser site permissions**, click **Manage site permissions**. There you choose whether Claude can act on every site except the ones you block, or only on the sites you allow, and you add those sites in the same dialog.

No second list is needed. Claude in Chrome, Anthropic's browser extension, uses the same site permissions. Changes to them apply without a restart, unlike the **Allow the built-in browser** switch, which takes effect when users restart Claude Desktop.